When a parenthetical after a citation tells the reader nothing more than the citation already does, it should be removed from the argument section. The test is whether the parenthetical contributes something of its own: "If a parenthetical doesn't add something the cite alone doesn't, cut it." That instruction comes from brief-section-drafter, the skill for drafting brief sections in the litigation-legal plugin of Anthropic's claude-for-legal repository.